The No Cows plugin, which brings the no-cows board into Claude through the no-cows MCP connector, is installed a single time by an admin. After that one installation everyone has it, according to the plugin's listing in the Claude marketplace on claude.com. The listing puts it this way: "Your admin installs it once; everyone has it."